An integration built on an older Haiku model that began failing on every call on April 20, 2026 may have been pointing at a model retired that day. Anthropic's advice for affected developers was to move to Claude Haiku 4.5. The model ID worth searching for in such a codebase is `claude-3-haiku-20240307`, which identifies Claude Haiku 3.